Anyone with a tracing destination set to Full content should know that, from December 15, 2026, it also received the prompts and responses of requests made to `POST /v1/chat/completions`. That path is the Claude API's OpenAI-compatible endpoint, and API tracing began covering it on that date. In exported traces, these requests appear under the span name `anthropic.chat.completions.create`.